The charts in the postmortem PDF from the "Ship Your First Managed Agent" workshop are computed by the agent from the log. The document around them is produced by code that the agent, by default `claude-opus-5-5` on Claude Managed Agents, writes and executes inside its cloud sandbox. What guides it is a statement of the required contents of a postmortem and nothing more. That statement is the skill named `postmortem-report`, which Claude Code attaches in the workshop's fourth part.